**Where do I set the cutoff at which a Claude Managed Agents lead stops spawning a handful of subagents and starts a workflow run?**

Write it as a sentence in the lead's `system` prompt. In Claude Managed Agents (beta), a workflow run handles work with many pieces better than a few direct spawns do, and the prompt can say when the lead should switch. An engineering lead that normally sends a change to three reviewers can be told:

```
When the change touches more files than three reviewers can cover, start a workflow run that gives each file to a Concurrency reviewer instead.
```

Small changes then go to three reviewer threads, and larger ones are split file by file. List the reviewer's ID under `predefined_agents` in the `workflows` block of the lead's `multiagent_20261001` config so that runs can use that agent.